Claude Duet, Anthropic's proactive agent for work, runs on Claude Opus 5.5 by default. When Anthropic took the agent out of research preview on December 10, 2026, it said that Claude Opus 5.5 holds context well over long, complex projects. Anthropic also called the model "our strongest daily driver for knowledge work and computer use."